A language-learning startup has kept its overnight code-cleanup job on Claude Opus 4.8 because Claude Opus 5, tried with default settings, looked too expensive. The trial skipped a third configuration: the newer model with its effort turned down. Effort is a per-request choice on Claude Platform that trades cost for intelligence.

On Anthropic's 478-problem SWE-bench Pro subset, priced as a customer is billed, Claude Opus 5 at `low` effort beat Claude Opus 4.8 at its default for about 30% of Opus 4.8's cost per solved task. At its own default, Opus 5 cost 21% more per solved task than Opus 4.8, so a default-to-default test hides this option.

The startup should rerun its sample jobs on Claude Opus 5 at `low` and compare cost per solved task. The `low` figure and the Opus 4.8 figure each come from one run in August 2026.